Chidi runs two subagents in a Python research tool: one tags incoming notes and the other writes the final analysis. He wants to pick the model for each himself instead of accepting whatever gets chosen.

The optional `model` field of `AgentDefinition` in the Python Agent SDK overrides the model for a single agent. It accepts an alias such as `"sonnet"`, `"opus"`, `"haiku"`, or `"inherit"`, or a full model ID. When the field is omitted, Claude Code picks the model in the subagent model order.

```python
from claude_agent_sdk import AgentDefinition, ClaudeAgentOptions

options = ClaudeAgentOptions(
    agents={
        "tagger": AgentDefinition(
            description="Tags incoming notes by topic",
            prompt="Assign topic tags to each note.",
            model="haiku",
        ),
        "analyst": AgentDefinition(
            description="Writes the final analysis",
            prompt="Summarize findings across the tagged notes.",
            model="opus",
        ),
    },
)
```